Network rules matter during a move from Claude Enterprise to Claude Desktop on a third-party provider (Claude Desktop on 3P). Until the cutoff date, the final day on which users can reach their work in claude.ai, leave access open to api.anthropic.com, storage.googleapis.com, claude.ai, hcaptcha.com, and *.hcaptcha.com. A user who imports a previously downloaded export file doesn't depend on any of them. They're needed for signing in and fetching an export in the import wizard.